**Briefing: what CData Connect AI's listing promises on security and setup**

*Subject.* CData Connect AI appears in the Claude marketplace under the tagline "Managed MCP platform for 350 sources". MCP is the Model Context Protocol, through which Claude reaches external tools and data. The page is at claude.com/marketplace/plugins/cdata-connect-ai and carries an "Add to Claude" option.

*Security statements.* The listing says the platform ensures "trusted boundaries", and it names three means of doing so. The first is enterprise security. The second is granular permissions, meaning access controls set at a fine level of detail. The third is complete audit trails, meaning full records of activity. All three are presented as the listing's own description of the product.

*Why those statements are relevant.* The access on offer is not limited to reading. According to the same listing, CData Connect AI connects Claude so that it can read, write, and act on upwards of 350 enterprise data sources in real time, with NetSuite, Salesforce and Snowflake given as examples. The connection runs through one remote MCP server that is fully hosted.

*Setup and cost statements.* On effort, the listing says that any source can be set up in minutes. On cost, it says that users can get started free. It states the free start without giving prices or limits.